Every night, Henrik's configuration job at a shipping insurer re-applies the same settings. He wonders whether linking the claims team's access set to its Slack channel again and again will pile up copies or raise errors.

In the beta Claude Tag organization API, that link is made with Attach Bundle. A Bundle is a set of grants for Claude sessions, and each attachment to a Slack channel or Slack workspace is a Bundle Target:

```
POST /v1/organizations/claude_tag/bundles/{bundle_id}/targets
```

Attaching a Bundle to a channel or workspace it is already attached to returns the existing Bundle Target. Henrik's job can send the same request each night and receive the attachment that is already in place.

The reverse operation differs. Detach Bundle, `DELETE /v1/organizations/claude_tag/bundles/{bundle_id}/targets/{target_id}`, returns 404 when repeated, so a cleanup step needs to expect that status.